**Returning to an old session: is the conversation still there?**

Yes, provided that you haven't deleted the session. A developer who sends a new `user.message` to a Claude Managed Agents (beta) session two months after creating it finds the earlier exchanges retained, even though sandbox files from the start are gone once their 30-day window closes. The conversation history stays with the session for as long as the session exists, and it is kept until session deletion.